If every citation in a deliverable carries a `[verify]` tag and the reviewer note at the top says that sources weren't verified, that is the behavior of Anthropic's `litigation-legal` plugin (claude-for-legal repository) when no research tool is connected. The plugin still functions in that state, but it handles less of the verification. Because the citation guardrails depend on a research tool, the plugin's README recommends connecting one as the first step.